To keep permissions tight, a print shop's developer gave the deploy job for the proofing-checklist plugin a key that can only write. Now she is adding a step that looks, after a timeout, at whether the files arrived anyway, and she wonders whether the same key will do.

It will not be enough. In the Claude Platform Plugins API, the checks that follow a failed upload are read requests, such as listing the plugin's versions or getting the plugin. A key that both uploads and verifies therefore needs a read scope in addition to `write:plugins`.

The verification step is worth the extra scope. No endpoint accepts an `Idempotency-Key`, a blind resend can store the same files twice, and a single version cannot be deleted. After a lost response, those reads are how the job learns whether to send again.